Claude Science is included in the Claude Team plan for scientists, the discounted Claude Team subscription for verified academic and non-profit research groups. Being included does not mean it is already switched on. An Owner or Primary Owner needs to turn it on in Organization settings > Claude Science, which is at claude.ai/admin-settings/claude-science.